An architecture firm's spec-sheet assistant refers to stored PDFs by reference instead of resending them, and its questions to Claude go through. When the developer copies the same request into a size check, an `invalid_request_error` comes back.

The size check uses Claude's token counting endpoint, `/v1/messages/count_tokens`, which is stricter than the Messages API about how a PDF arrives. A `document` block with a `file` or `url` source is accepted when creating a message but is not supported for counting. The endpoint takes base64-encoded PDFs, under the same PDF requirements as the Messages API.

For the count, the developer reads the PDF's bytes, encodes them as a base64 string and builds the block this way in Python, where `pdf_base64` holds that string:

```python
document_block = {
    "type": "document",
    "source": {
        "type": "base64",
        "media_type": "application/pdf",
        "data": pdf_base64,
    },
}
```

With this block in the user message's content, the response reports `input_tokens`.